**Q: I already wrote a security-reviewer subagent for Claude Code. Do I need to build a separate role if I want it on an agent team?**

No, the same definition works in both places. Agent teams are an experimental Claude Code feature, enabled with `CLAUDE_CODE_EXPERIMENTAL_AGENT_TEAMS=1`, in which a lead session coordinates independent teammate sessions. When a teammate is spawned, you can point to a subagent type from any of four scopes: project, user, managed, or plugin. This holds in both display modes, in-process (teammates reached through the agent panel) and split-pane (each teammate in its own pane). A role such as a security-reviewer or test-runner is therefore written once and serves both as a delegated subagent and as a teammate.